**I've just inherited a Meta ad account and want a broad health check before touching anything. Which skill in Meta Ads Skills by PaidSync.ai does that, and what does it look at?**

Use `meta-account-audit`. This skill, part of the Meta Ads Skills by PaidSync.ai plugin on the Claude marketplace, audits a Meta (Facebook and Instagram) ad account end to end. Among the things it examines are whether each ad set can exit learning on its optimisation event, the attribution settings, the campaign structure and the budget split. Like the plugin's other skills, it can work from Ads Manager exports or live through the bundled PaidSync connector.